**Q: I read a while back that pulling Cowork and Claude Code sessions through Claude's Compliance API was a beta feature. I'm assuming it's still in beta?**

That information is out of date. The coverage did launch in beta for Claude Enterprise customers on August 11, 2026, but Anthropic posted an update dated August 26, 2026 saying it was now generally available. The general availability applies to Claude Cowork on desktop, web, and mobile, and to Claude Code in the CLI and on desktop. The Compliance API is the interface through which compliance and security teams retrieve session content and metadata. In that same August 26 update, the coverage Anthropic listed as beta was for other products: the Microsoft 365 add-ins and Claude Science.